**Q: Am I correct that Zoom's 4706 can mean two different things? I've seen it with different text on different days.**

You are. The Zoom plugin for Claude lists two messages for Zoom OAuth error 4706 in its error reference.

The first is "Client ID or client secret is missing." Here the client ID and client secret are absent from either the header or the request parameter, so verify that they are entered correctly in the header or the request parameter.

The second is "Missing grant type." OAuth requires a grant type, and this message means that it is missing in the header. The fix is to verify that the grant type is entered in the header.

Reading the message text shows which of the two checks applies.